Sofia maintains Linux video kiosks in a hotel chain's lobbies. One kiosk reports 4002 and another reports 5002, and she has to decide which piece of equipment the on-site technician should look at in each hotel.

The kiosks run on the Zoom Video SDK for Linux, whose `ZoomVideoSDKErrors` enum groups audio and video errors together. Four codes appear in the API reference in the Zoom plugin, part of Anthropic's `knowledge-work-plugins` repository:

```cpp
// Audio/Video errors
ZoomVideoSDKErrors_Session_Audio_Error = 4001,
ZoomVideoSDKErrors_Session_Audio_No_Microphone = 4002,
ZoomVideoSDKErrors_Session_Video_Error = 5001,
ZoomVideoSDKErrors_Session_Video_Device_Error = 5002,
```

Code 4002 is `Session_Audio_No_Microphone`, so Sofia sends the first technician to the microphone. Code 5002 is `Session_Video_Device_Error`, whose name points the second technician at the video device. The other two codes are `Session_Audio_Error` at 4001 and `Session_Video_Error` at 5001. Both audio codes begin with 4 and both video codes begin with 5.